Anthropic's "The Founder's Playbook: Building an AI-Native Startup" calls it a rookie founder mistake to ask customer interviewees a generic question about the future, such as "would you use something like this?" It prefers querying the relevant past: "tell me about the last time you dealt with this problem." The guide says Claude can help build an interview framework that surfaces what people actually do, flag draft questions that are leading or too broad, and design follow-ups that probe deflections or vague answers.